An organization that ships Claude Code through its own distribution channels may not want users updating it themselves. Disabling the auto-updater with `DISABLE_AUTOUPDATER` isn't enough for that, because a user can still run `claude update` by hand. The stricter environment variable is `DISABLE_UPDATES`: with a value of `1`, it blocks every update, and that covers manual runs of both `claude update` and `claude install`.

```bash
export DISABLE_UPDATES=1
```